**My `~/.claude/settings.json` has `fastMode` set to true, and I assumed that always wins. How can one Claude Code session still refuse to go fast, and can I do that on purpose?**

The setting doesn't always win. The environment variable `CLAUDE_CODE_DISABLE_FAST_MODE` switches fast mode (Claude Code's quicker, higher-cost-per-token mode) off for a single session, and the `fastMode` key has no power to re-enable it in that session. So if a session ignores your saved `true`, check whether that variable is present in the environment you launched Claude Code from. You can use it deliberately too: it's the per-session override for `fastMode`, letting you run one session without fast mode and without editing your settings file.